To budget a service that rewrites weather bulletins as two-sentence text alerts, a developer counts the words in a sample alert and multiplies by daily volume. The Claude API requests include no reasoning settings of any kind, so he treats the visible text as the entire output.

That estimate can miss a line item. If a Claude model's default runs thinking, a request that sets neither `thinking` nor `effort` spends output tokens on thinking in addition to the alert itself. The code gives no hint of it, because the cost comes from what is left out.

When estimating spend from code, look up what the configured model does with both settings omitted. Defaults vary by model and change across releases, so consult current documentation or the live Models API. Where responses carry it, `usage.output_tokens_details.thinking_tokens` meters the thinking spend directly.